**Profile: How Larisa Cavallaro Describes Her Work at Zapier After Claude Cowork**

Larisa Cavallaro is an AI Automation Engineer at Zapier and one of three employees Anthropic interviewed about Claude Cowork, which gives Claude access to local files so it can complete tasks autonomously. Her account moved through three layers of change.

The first layer was speed and scale, which she called the most obvious shift. Beneath it, she said, lay a deeper change: access. Cowork let her interact with layered data in ways she couldn't before, build clear visual reports in minutes instead of waiting on someone else, and "actually make the case for something with evidence."

The second layer went beyond analysis into skills she had not expected to pick up. Cavallaro reported learning how to handle new file types, how to push code to GitLab, and how to host projects on Vercel. She also said she came to understand security standards at a level she had not reached after four years of working in security.

The third layer was her conclusion about competence. She said the barrier between "having an idea" and "shipping something" had collapsed. What matters now, in her words, "isn't knowing how to do every step. It's knowing clearly what you're trying to accomplish and being able to direct toward that outcome." She did not claim that the effort had disappeared. Execution remained real work, she said, though the ceiling on what a single person can ship had moved dramatically. She ended her answer by saying, "I genuinely cannot remember doing my job without it."